Tomasz, on call for a logistics company's platform team, sees that one session was turned away before it started. He wants to know which script said no and on what grounds.

In the openshell-policy reference of anthropics/claude-quickstarts, which runs Claude Managed Agents tools in NVIDIA OpenShell sandboxes, two scripts share the per-session work. `../openshell/on-work.sh` owns the sandbox lifecycle and the token handoff. `dispatcher/hook.sh` makes the decisions, so Tomasz should look there.

The hook takes the session's profile, the settings for one kind of agent, from the operator's environment map. It reads the agent's id and version from the session, using the session's own token. It then refuses a session that a stop (the kill switch) covers, and it refuses an agent that the profile does not admit. Only one run happens per session at a time.